# Code review: a pre-filled link to claude.ai/code

A developer submitted a link for an internal tool that should open a new Claude Code cloud session, with a bug's description as the prompt and two repositories selected.

```text
https://claude.ai/code?text=Fix the login bug&repositories=acme/webapp acme/api
```

**Approach: approved.** Query parameters on the claude.ai/code URL are the way to prefill a new session's prompt, repositories and environment, and integrations like this one are what they are for.

**Parameter name.** `text` is not among the accepted parameters. Prompt text goes in `prompt`, or in its alias `q`.

**Encoding.** The prompt contains raw spaces. Each value must be URL-encoded, which turns the phrase into `Fix%20the%20login%20bug`.

**Repository list.** `repositories`, whose alias is `repo`, takes `owner/repo` slugs separated by commas, not spaces.

Corrected link:

```text
https://claude.ai/code?prompt=Fix%20the%20login%20bug&repositories=acme/webapp,acme/api
```

**Optional addition.** To preselect an environment as well, append `environment` with that environment's name or ID, encoded like the other values.

**Help text for first-time users.** Some teammates may land on a page with only a GitHub login button. Tell them that working in a GitHub repository in a cloud session means connecting their GitHub account, or, if they use the GitHub CLI, running `/web-setup` in the Claude Code CLI. Anyone who prefers not to connect GitHub can use Remote Control, which keeps Claude Code on their own machine while they follow it from a browser or phone.